Savings of over $400,000 a year in recruitment costs and a 30% improvement in EBITDA margins, a measure of operating profitability, followed when one company kept up 10,000 monthly candidate screenings with 12 interviewing staff instead of 33. That was 64% less staff time. Anthropic's case study reports these results for Legal Soft, which adopted the AI interviewing platform that recruiting company micro1 built on Claude.